**Q: After I change a teammate's workspace role through the Claude API, do I just get an empty success response, or is there something I can log?**

You get a body back. The Claude API's beta Update Workspace Member endpoint, which changes a User's role in a Workspace, returns a `BetaWorkspaceMember` object. An example 200 response after a request that sets the role to `"workspace_admin"` looks like this:

```json
{
  "type": "workspace_member",
  "user_id": "user_01WxYzAbCdEfGhJkMnPqRsTu",
  "workspace_id": "wrkspc_01AbCdEfGhJkLmNpQrStUvWx",
  "workspace_role": "workspace_admin"
}
```

In that example, `type` is `"workspace_member"`, `user_id` identifies the User, `workspace_id` identifies the Workspace, and `workspace_role` holds the role. Those fields give your log the who, the where and the role.